Files API availability on Microsoft Foundry (hosted on Anthropic) consists of one entry. The Messages API is marked Available for all models, so a request can point to an uploaded file through its `file_id` in a `document`, `image` or `container_upload` block. Managed Agents, which elsewhere can mount uploaded files in a session's sandbox, has no entry for this platform.